Two ideas never got a fair trial while a car repair estimate writer on the Claude API was being sped up: one was left out of the combined setups, and the other was only timed on a single request. The developer considers booking a separate test day. A measured latency search, which weighs many speed changes on an eval, already has a place for them. A pass runs a set of setups over the same tasks, interleaved, with the baseline among them. The tests that remove each kept change run in the same passes as the result they examine. Those passes also add, once each, every change left out of the combinations and every change that hasn't yet met the eval. An addition that helps goes into the result, and the check then repeats once on the new result.